**My feedback form on Paperform has piled up a lot of answers. How could Claude help me see what people said last month, and where would its numbers come from?**

The Paperform plugin for Claude includes a skill for this, `summarise-responses`. Its listing describes three steps: it finds a form's submissions, filters them, and summarises what respondents said. Date is the listing's example of a filter, which suits a question about last month's answers. As for numbers, the listing states that counts are "taken only from the data." The skill is meant for requests such as "summarise responses".